An engineer at a water utility keeps hearing that AI helps attackers. He asks a colleague whether anyone is testing it on the defenders' side, for essential systems like the ones he keeps running.

His colleague points to "Experimenting with AI to Defend Critical Infrastructure," an Anthropic article dated January 8, 2026. It describes how Anthropic partnered with Pacific Northwest National Laboratory to explore how AI can help defenders find and fix vulnerabilities before attackers do. The aim includes both finding and fixing, and it is a matter of timing, since defenders need to reach a flaw first. Anthropic frames the partnership with the laboratory as exploration and experiment, which is how the engineer should describe it if he raises it at work.